The IT administrator at a company with sixty repositories worries that automatic reviews could run up a bill nobody expected, and his manager wants to see whether the spending pays off. Code Review in Claude Code gives admins three controls over spend and usage. Monthly organization caps define the total monthly spend across all reviews. Repository-level control enables reviews only on the repositories the admin chooses. An analytics dashboard tracks pull requests (PRs) reviewed, acceptance rate and total review costs. He could set a monthly cap, switch reviews on for the handful of repositories that matter most, and bring the dashboard's acceptance rate and cost totals to his manager.